Suppose you want Claude Code to work with Notion, Linear, Google Drive, or an internal API that your company built. None of these is among the named Claude Code integrations (Chrome, GitHub Actions, GitLab CI/CD, Code Review, Claude Tag). The way to hook them up is through MCP servers or connectors, which between them can link Claude Code to almost anything.